Reviewing a pull request, an infrastructure lead sees that the new MCP authorization server takes whatever web address an unknown client sends as its ID and downloads it immediately. The same machine can reach an internal admin endpoint, and that makes her uneasy.

Her concern matches a risk named in Model Context Protocol proposal SEP-991 (created 2025-07-07, Final and kept as a historical record, with the current specification authoritative). With Client ID Metadata Documents, the `client_id` is a URL to the client's JSON metadata, and the authorization server fetches it. A malicious client could exploit this for Server Side Request Forgery (SSRF), making the server send non-metadata requests on its behalf, for example to a private administration endpoint that the server can access.

The prevention is to validate the URL, and the IPs it resolves to, before initiating the fetch. She asks the author to add both checks ahead of the download.